# Decision guide: where should a Claude Code hook record events?

Three examples in the advanced reference (`references/advanced.md`) of the plugin-dev plugin's hook-development skill, in `anthropics/claude-plugins-official`, record activity without blocking it. Each reads the hook's JSON with `input=$(cat)` and ends with `exit 0`. They differ in what they keep and where it goes.

**If you want a local file that shows who did what and when,** use the audit logging pattern. It appends one pipe-separated line per call to `~/.claude/audit.log`, holding a timestamp, `$USER`, the tool name and the full input.

```bash
tool_name=$(echo "$input" | jq -r '.tool_name')
timestamp=$(date -Iseconds)
echo "$timestamp | $USER | $tool_name | $input" >> ~/.claude/audit.log
```

**If you want events in a database table,** use the database logging pattern. It stores the event name `PreToolUse` and the raw input in `hook_logs (event, data)`. Error output from `psql` is discarded by `2>/dev/null`.

```bash
psql "$DATABASE_URL" -c "INSERT INTO hook_logs (event, data) VALUES ('PreToolUse', '$input')" \
  2>/dev/null
```

**If you only need counts per tool,** use the metrics pattern. The tool name becomes part of a counter sent to a monitoring system at `statsd.local` on port 8125, and the rest of the input is not sent.

```bash
echo "hook.pretooluse.${tool_name}:1|c" | nc -u -w1 statsd.local 8125
```

**If a basic hook already does the job,** stay with it. The reference concludes that advanced techniques are for cases where basic hooks are insufficient, and that simplicity and maintainability should always come first.